**Reading what a plugin actually runs**

Knowing exactly which commands a Claude Code plugin executes requires looking at its files, since the `/plugin` details pane lists hooks without their commands. That pane may offer **View on GitHub** or **Open homepage**; if both are missing, go to the marketplace repository that `claude plugin marketplace list` reports. Inside the plugin's directory, hook commands are in `hooks/hooks.json`, the command or URL for each MCP server is in `.mcp.json`, and every file under `bin/` needs reading as well.